**Q: I can't find a proxy flag for the MCP Inspector CLI. Am I missing it? And does proxy support add overhead to my CI runs that don't use one?**

You aren't missing anything, because no Inspector-specific flag is needed. The CLI takes its proxy settings for remote HTTP/SSE servers from the standard environment variables: `HTTPS_PROXY` and `HTTP_PROXY` (or their lowercase forms) choose the proxy, while `NO_PROXY` exempts hosts. Your command line stays the same either way:

```bash
mcp-inspector --cli https://api.example.com/mcp --transport http --method tools/list
```

As for overhead, the proxy agent is loaded lazily, so a run that has no proxy pays nothing for the feature.